**What the anthropic-sdk-php REVIEW.md says not to report**

Under "Don't report these", `REVIEW.md` in anthropics/anthropic-sdk-php tells reviewers of the Anthropic SDK for PHP to pass over a missing runtime check of an API response, a missing runtime type check of input the caller's types cover, and missing client-side validation. They should not suggest one as an idiom or for robustness. The exceptions are a value that decides a security or permission question and a read into an error body that may not be an object and would otherwise throw. Reviewers also skip what an application can do to its own process, credentials or telemetry.